SFT, DPO, GRPO, and Reward Modeling are the four methods covered by a single skill in a Claude marketplace plugin for the Hugging Face ecosystem. A user who wants to train a language model with any of them would turn to the model training skill, which belongs to the Hugging Face Skills plugin alongside seven other specialized skills.